**Q: I thought setting `forceLoginOrgUUID` was enough to block other organizations from Claude Console sign-in in Claude Desktop. They can still get in. Why?**

The block that was announced earlier now needs a second key. Claude Desktop v5.11492.0 (2026-11-12) added `enforceConsoleSignInOrgList` for third-party deployments, which use the organization's own model provider. When it is on and `forceLoginOrgUUID` is set, only the listed organizations can use Claude Console sign-in. When it is off or unset, other organizations still work, and the result is a warning in the log.

The key can be set only in a device profile. Add your own Console organization's ID to the list before turning it on, since organizations that aren't listed can't use Console sign-in once it is enforced.